A prompt cache read has no flat price on Claude Platform. It is charged as a fraction of the base input price of whichever model serves the request. Claude Fable 5.1, Fable 5.2, Mythos 5.1 and Mythos 5.2 use 2.5%. Claude Opus 5.5, Opus 5.6, Sonnet 5.5 and Sonnet 5.6 use 5%. Other models, Claude Haiku 4.5 among them, use 10%.